**Q: Why is claude.ai/design going away, and how long do I have?**

Claude Design started as a standalone site at its own URL, claude.ai/design. Since September 16, Design has also worked inside every Claude conversation, where it can use your context, files, and connectors. That left two versions, and Anthropic says running two versions slows down fixes for both. It therefore announced on October 8, 2026 that it is folding the standalone site into Claude. The standalone version stays at claude.ai/design until December 14, which gives users time to move over. Claude Design itself continues inside Claude.